**Decision guide: two assumptions to test before enabling optional Claude Code telemetry**

Claude Code's OpenTelemetry (OTel) export is opt-in, and several variables widen what it sends to your backend. Administrators choosing among them should question two assumptions.

**"We already log raw bodies, so the tool flags add nothing."**

`OTEL_LOG_RAW_API_BODIES` logs Messages API request and response bodies, and enabling it implies consent to everything the other `OTEL_LOG_*` content flags would reveal. Code Mode needs extra care, though. Output that code read but never handed back to Claude can be missing from the bodies, and it can reach your backend once `OTEL_LOG_TOOL_CONTENT` or `OTEL_LOG_TOOL_DETAILS` is set. Either variable is enough.

- If sessions use Code Mode, review those two variables apart from raw body logging.
- If you want tool arguments, such as Bash commands and file paths, the relevant setting is `OTEL_LOG_TOOL_DETAILS=1`.
- If you want tool content in trace spans, such as file contents and command output, the setting is `OTEL_LOG_TOOL_CONTENT=1`.

Configure the backend to filter or redact the resulting attributes as needed.

**"Developers will see that their machine is being identified."**

`OTEL_RESOURCE_INCLUDE_HOST=1` adds the machine's name and ID, which are otherwise left out, as `host.name` and `host.id`. Claude Code shows users no notice when the variable comes from managed settings.

- If you put it in managed settings, inform the people who use those machines that both attributes are being exported. A host name often contains a person's name, and `host.id` is a lasting identifier.
- If you don't need to know which machine a session ran on, leave the variable unset.